The `budget` keyword argument sits next to `agent` and `environment_id` in the Python call `client.beta.sessions.create`, and it gives a Claude Managed Agents (beta) session a spending cap. The returned session reports the cap at `session.budget.max_list_cost.amount`. Below, that value is `125`, counted in cents, or $1.25. Most session samples need changes on Amazon Bedrock.

```python
session = client.beta.sessions.create(
    agent=agent.id,
    environment_id=environment.id,
    budget={
        "type": "limit",
        "max_list_cost": {"amount": "125", "currency": "USD"},
    },
)
print(session.id, session.budget.max_list_cost.amount)  # sesn_01... 125
```